To print only an agent's final answer in TypeScript, loop over the session's messages and check three things: the type is `"result"`, the subtype is `"success"`, and `is_error` is false. The answer is then in `message.result`.

```typescript
import { query } from "@anthropic-ai/claude-agent-sdk";

for await (const message of query({
  prompt: "Summarize the open TODOs in this repo",
  options: { model: "claude-sonnet-5", allowedTools: ["Read", "Glob", "Grep"], maxTurns: 8, cwd: "/path/to/repo" },
})) {
  if (message.type === "result" && message.subtype === "success" && !message.is_error) {
    console.log(message.result);
  }
}
```

Here the options pick a model, pre-approve three tools, cap turns at 8 and set the directory. The messages come from the Claude Agent SDK's `query()` function.